`Anthropic.Foundry` is the C# package for Claude in Microsoft Foundry, and it is added with the dotnet CLI:

```bash
dotnet add package Anthropic.Foundry
```

The Go counterpart is `github.com/anthropics/anthropic-sdk-go/v2/foundry`. Go programs that authenticate with Microsoft Entra ID also fetch the Azure Identity library, `azidentity`:

```bash
go get github.com/anthropics/anthropic-sdk-go/v2/foundry

# For Entra ID authentication, also install the Azure Identity library
go get github.com/Azure/azure-sdk-for-go/sdk/azidentity
```